An operations engineer reaches internal servers through a proxy command in her SSH configuration. Remote sessions in Claude Desktop worked without any recorded host keys until the app updated, and now those servers fail to connect.

Her device uses Claude Desktop's built-in SSH client. Before Claude Desktop 2.9939.0, that client skipped host key verification for hosts reached through a `ProxyCommand`. From 2.9939.0 on, these hosts get the same check as a host reached directly. Each server's key must be in the device's `~/.ssh/known_hosts` as a plain entry, because the built-in client doesn't prompt to accept a new key and doesn't evaluate `@cert-authority` entries. Connecting to each server once from a terminal, before using it in the app, is the way to prepare it.